**`search_meetings`, `get_meeting_assets`, then REST**

`search_meetings` and `get_meeting_assets` are the two Zoom MCP tools in the hybrid MCP-then-REST example of the Zoom plugin's `zoom-mcp` skill, in Anthropic's `knowledge-work-plugins` repository. The first takes a query `q` plus `from` and `to` dates written as YYYY-MM-DD. The second takes a `meetingId`, which can be a meeting ID or a UUID. Step three is conditional and leaves MCP for the plugin's REST API skill, `zoom-rest-api`.

```text
1. search_meetings
   q: "client onboarding"
   from: "2026-03-01"
   to: "2026-03-06"

2. get_meeting_assets
   meetingId: "MEETING_ID_OR_UUID"

3. If the user then wants to reschedule or delete the meeting,
   route to zoom-rest-api and perform the CRUD operation there.
```